Rewinding a session to the point before the last prompt carries the risk of silently discarding unobserved messages. The Claude Agent SDK for Python gained a safe way to do it in release 0.2.137, through a pair of options on `ClaudeAgentOptions`. Forking the session at an earlier transcript entry is handled by `resume_session_at`, while the check that the discarded entries all belong to one specific turn is handled by `resume_drops_turn`.